`/claude-api hillclimb` treats iterating on a broken measurement as worse than not iterating at all. An eval for a Claude-powered app can execute without errors and still report misleading numbers. In that situation the loop "improves" an artifact of the harness, victory is declared, and nothing of value ships. The flow therefore rules out a lying harness before it spends a round.